**The computer use tool's double role for browser developers**

The computer use tool matters to browser use developers in two ways. It is the tool to choose when a task leaves the browser and Claude needs control of a full desktop. Its guidance also applies to an executor, the code that runs calls for `browser_toolset_20260801`. That includes the implementation best practices (action delays, action validation and logging), the advice on optimizing model performance with prompting, and the advice on managing screenshot history.